# Code review: an error-wrapping change in a gateway for Claude Code

**Proposed change.** An LLM gateway that serves Claude Code would keep each upstream status code, replace every error message with one uniform string, and prepend a note to `system` on some requests. The replacement message is:

```text
Upstream request failed
```

**Comment 1: blocking.** Most of Claude Code's automatic retry logic matches on the upstream's error wording. Wrapping errors in a gateway envelope breaks that recovery even though the status code is preserved. Forward error response bodies unmodified.

**Comment 2: a case this would break.** When the upstream rejects `output_config.effort` or its `anthropic-beta` value, Claude Code resends once without them and drops them from later requests. No gateway work is needed while the `400` passes through intact and its message names `output_config.effort` alongside `Extra inputs are not permitted`, says the model doesn't support the effort parameter, or (v2.1.310 or later) starts with `Unexpected value(s)` and lists `effort-2025-11-24` for the `anthropic-beta` header. The uniform string erases all three.

**Comment 3: if the envelope must stay.** Its message has to carry a stable `capability_rejected:` token. Claude apps gateway, Anthropic's self-hosted gateway, substitutes such tokens for cloud providers' wording, for example `capability_rejected: prompt_too_long`. For a rejected thinking signature, the rewritten message should include:

```text
capability_rejected: thinking_signature
```

Claude Code then recognizes the rejection and sends a single retry without the earlier thinking blocks.

**Comment 4: drop the `system` edit.** The API's preserved thinking check fails when `system`, `tools` or earlier `messages` content differs from the request that produced the thinking. The edit could make this gateway the cause of `bound to a different conversation` rejections.